School lunch menus are produced by a Java service, and the district's vendor wants Claude to write short dish descriptions through AWS. One module builds with Gradle and another with Maven, so the developer needs the dependency list in both formats.

Calling Claude in Amazon Bedrock from the Java SDK takes a pair of artifacts from the group `com.anthropic`. They are `anthropic-java` and `anthropic-java-bedrock`, each at version 3.27.0, and both go into the build.

The Gradle module declares:

```kotlin
implementation("com.anthropic:anthropic-java:3.27.0")
implementation("com.anthropic:anthropic-java-bedrock:3.27.0")
```

The Maven module declares the same two coordinates in XML:

```xml
<dependency>
    <groupId>com.anthropic</groupId>
    <artifactId>anthropic-java</artifactId>
    <version>3.27.0</version>
</dependency>
<dependency>
    <groupId>com.anthropic</groupId>
    <artifactId>anthropic-java-bedrock</artifactId>
    <version>3.27.0</version>
</dependency>
```